**All installs of our MCP tunnel (Claude Enterprise) are on the new connect token. Who retires the old one, and what do I tell them to click?**

Ask an Owner, meaning someone with the Owner or Primary Owner role. In claude.ai, they open the tunnel's page from **Organization settings > Tunnels**, identify the old token by its partial **Token** value, open that token's three-dot menu and select **Revoke**.

Confirm before you ask that no install still uses the old token, since an install disconnects when its token is revoked. If the tunnel's page shows a **Beta** badge or **Beta token**, or has no **Connect tokens** section, it's a research preview tunnel, and you should read the "Upgrading from research preview" guide first.